Claude Science for Cowork is an alternative setup for organizations that want the **Chat and Cowork unified** setting to stay off. It offers fewer features than the standard setup of Claude Science (beta) in Claude. An admin who chooses it does so in place of two standard steps: turning on **Chat and Cowork unified** in **Organization settings > Capabilities**, and running **Set up** in **Organization settings > Claude Science**.